**Q: Share chats is definitely on for our Claude Enterprise org, yet I can't share the conversation where Claude ran code and built my report. Is this a bug?**

Probably not. **Share chats** alone isn't enough for that kind of conversation. In Claude Enterprise, a conversation that used its sandbox can be shared only when two settings are both on in Organization settings: **Share chats** and **Share cloud sessions**. If either is off, sharing that conversation isn't possible. Since you know the first is on, ask your admin or helpdesk to check **Share cloud sessions**. Sharing is among the areas that admins review when rolling out unified Claude, the combined chat and Cowork experience.